**Q: Every time I restart my notebook, will the Claude Cookbook's summary-indexed RAG database re-embed everything? That sounds wasteful.**

It won't. The `SummaryIndexedVectorDB` Python class in the Claude Cookbook retrieval augmented generation guide (July 2, 2024) saves itself to disk as a pickle file for persistence and quick loading in later sessions. It also keeps a query cache that makes repeated queries more efficient:

```python
self.query_cache = {}
self.db_path = f"./data/{name}/summary_indexed_vector_db.pkl"
```

`name` is the value you pass when creating the database. If the pickle file already exists, `load_data` loads it rather than calling Voyage AI again. During a search, a query found in `query_cache` reuses its stored embedding, while a new query is embedded and added. The saved file contains the embeddings, the metadata and the query cache.